**What an agent can do, and who approves it**

An agent built with the Claude Agent SDK can search the web, run commands, and read, write, or edit files using capabilities that come from Claude Code; these are its built-in tools. A developer may want some tools to run automatically while others wait for approval. The Agent SDK capability that draws this line is called permissions.